Seven of the eight connector categories in Anthropic's Operations plugin (knowledge-work-plugins repository) come with at least one included MCP server, and one category comes with none. In that category, the user connects a tool themselves, and Coupa, SAP Ariba and Zip are the options named for it. The category is Procurement, written in plugin files as `~~procurement`.